Claude on Google Cloud brings together contributions from two companies on safety. Anthropic supplies its safety-focused Claude models, while Google Cloud supplies infrastructure, unified governance, and security controls. Anthropic's page for the offering sums up this combination with the phrase "Safety at every layer," and lists it among the reasons the offering is built for performance, safety, and scale.